Chatway's customer service helpdesk includes a built-in AI chatbot, ticketing, automations and mobile apps, according to the Claude marketplace listing for the "Omnichannel Customer Support - Chatway" plugin. The listing attributes these four components to the helpdesk itself. The plugin is offered for managing omnichannel customer support in Claude with Chatway.